Q4'24E and Q3'24A end in different letters that tell a reader which figures are forecast and which are reported. E stands for estimate and A stands for actual. An earnings update report written to the template of the earnings-analysis skill follows this convention, which the skill, found in the earnings-reviewer plugin of the anthropics/financial-services GitHub repository, lists under the heading Year Notation.